A team that wants a weekly what-changed brief on a technical topic, compiled from software blogs, can start from a ready-made Claude Managed Agents quickstart. It pairs an agent definition stored in `agent.md` with a scheduled deployment stored in `deployment-weekly-field-digest.yaml`, so the scan repeats every week. This template is called Field monitor.